Phase 4 of the `/feature-dev` workflow in Anthropic's feature-dev plugin presents architecture options, and the plugin's README addresses users who find them overwhelming. Its first advice is to trust the recommendation, because it is based on codebase analysis. A user who is still unsure can ask for more explanation. When in doubt, the README says to pick the pragmatic option.